Has zero data retention (ZDR) taken effect for your customers' Claude traffic on a cloud platform? Treat the answer as unknown until you have confirmation. Access might have to be set up first, which is also why the conversation should happen before anyone accepts the terms for offering ZDR to end customers. This holds for every cloud platform. The people to contact ahead of acceptance, and whose confirmation you wait for, are your Anthropic account team.